# Questions and answers: surprising log patterns with Claude Tag's federated agent access

Federated agent access lets Claude Tag exchange an Anthropic-issued identity token for access to AWS, Google Cloud, or your authorization server. These answers cover logs that seem to hold too few or too many entries.

**Why do requests from different threads share one CloudTrail session?**
For a connected AWS role, the same agent reuses its credentials for as long as an hour, so several threads can fall under one session.

**I edited the AWS trust policy. When does it take effect?**
At the next sign-in, since credentials already issued to Claude are untouched by the change. A new sign-in happens as those credentials approach expiry, or within about five minutes when AWS keeps responding with 403.

**Google Cloud refused the exchange, yet Cloud Audit Logs are empty. Was no token issued?**
An empty log doesn't show that. The Security Token Service API entry covers the exchange, and the IAM Service Account Credentials API entry covers impersonation of a named service account. Both are Data Access audit logs, off by default. Google also doesn't record every refused exchange.

**My authorization server logs a grant for every single request. Why?**
Look at `expires_in` in your token response. If it is missing, under 5 minutes, or over 1 day, Claude exchanges a fresh token each time. A valid response is a JSON body with `access_token` and `expires_in`; if it includes `token_type`, the value must be `Bearer`.